**I want to check both the signature and the build provenance of an MCP tunnel release. What are the cosign flags?**

Use cosign 3 or later. For each Claude Enterprise MCP tunnel artifact, `cosign verify` checks the signature and `cosign verify-attestation --type slsaprovenance1` checks the provenance. Both take the same identity and OIDC issuer flags. Replace the placeholders with digests from the MCP tunnel releases page:

```bash
(
  set -- \
    --certificate-identity-regexp '^https://github\.com/anthropics/(mcp-gateway|tunnel)/\.github/workflows/publish\.yml@refs/heads/main$' \
    --certificate-oidc-issuer https://token.actions.githubusercontent.com
  for REF in \
    us-docker.pkg.dev/anthropic-public-registry/charts/tunnel@<chart-digest> \
    us-docker.pkg.dev/anthropic-public-registry/images/tunnel-gateway@<gateway-digest> \
    us-docker.pkg.dev/anthropic-public-registry/images/tunnel-client@<client-digest>
  do
    cosign verify "$@" "$REF" > /dev/null &&
      cosign verify-attestation --type slsaprovenance1 "$@" "$REF" > /dev/null &&
      echo "Verified $REF" || exit 1
  done
)
```

The loop covers the Helm chart, the proxy image and the client image. Deploy only if all three print `Verified`.